**I assumed that allow and block entries in Claude Tag have the same defaults when I only give a host. Do they?**

They differ. A domain entry in a Claude Tag bundle either allows or blocks a host, and the fields that you leave out of its `match` object get defaults that depend on the action.

An allow entry is narrow by default: it covers the methods `GET`, `HEAD` and `OPTIONS`, port `443`, and every path. A block entry is broad by default: it covers every method, every port, and every path. To change these, set `methods`, `ports` or `path_patterns` in `match`. Even with its broad defaults, a block entry doesn't govern Claude's fetch tool or plain HTTP requests, which follow the environment's network access. The Claude Tag API is in beta for Claude Enterprise plans.